**Choosing a Claude Code hook to stop an action**

To stop a tool call in Claude Code, exit 2 from a `PreToolUse` hook. A prompt is rejected the same way from `UserPromptSubmit`, an expansion from `UserPromptExpansion`, and compaction from `PreCompact`. A requested model switch is refused by exit code 2 from `PreModelSwitch`, and the user sees the hook's stderr. To keep a loading skill's shell command from running, use `PreSkillShellCommand`; the skill still loads, only without that command's output.